**Post-incident review: the $650 that belonged to no cost code**

*Summary.* A finance team on Claude Enterprise pulled a monthly cost report from the Usage and Cost Analytics API, grouped only by the project tag `cost_code` (beta). A project tag is a key and value on a claude.ai project. The report had two rows, $1,164 USD for `CC-4410` and $650 USD for `null`, and the team filed the `null` row as a bug.

*Investigation.* Grouping by the tag alone combines everything that shares a value. An engineer added the project grouping and got four rows. Market analysis ($864) and Contract review ($300) both carried `CC-4410`, which accounted for the $1,164. The $650 split in two. Office move, a project without a value, showed a `null` tag and $150. The remaining $500 had `null` for project and tag, which marks usage outside any project. Projects with no usage or cost that month had no row at all, as expected.

*First attempted fix.* Someone tagged Office move and reran the report, and the $150 stayed under `null`. Usage keeps the value that its project had when the usage occurred. Setting, changing or removing a tag later leaves earlier usage where it was.

*Second lead.* Some of the chats outside projects had tags of their own. These reports count only a project's own tags, so a chat or session tag gives such usage no value. The spend by project or tag page (claude.ai/admin-settings/usage/projects) behaves differently: its totals include chat and session tags. It also supplies totals or a CSV file without code, for the periods that it offers.

*Outcome.* The report was correct. The team now tags each project before work in it begins.